**Is there a cheap way to check what's actually sitting in our Claude Files API storage? I've lost track after weeks of testing in TypeScript.**

Listing costs nothing, because it is one of the free file operations alongside upload and delete. Loop over `client.files.list()` with `for await` and print each entry:

```typescript
import Anthropic from "@anthropic-ai/sdk";

const client = new Anthropic();

for await (const f of client.files.list()) {
  console.log(`${f.id}: ${f.filename} (${f.size_bytes} bytes)`);
}
```

Each line shows a stored file's ID, its name and its size in bytes. The Files API is out of beta, so `client.files` needs no beta header, provided you have SDK 0.119.0 or later. It isn't available on Amazon Bedrock or Google Vertex AI.